**Searching the Rust SDK for an automatic tool loop**

Automatic execution of Claude's tool requests is offered in Python, TypeScript, C#, Go, Java, PHP and Ruby through the beta tool runner. A developer hunting for the same helper in Rust won't find it, because that SDK doesn't have one. The route for Rust is to process tool calls and return their results in code you write, which is known as the manual loop.